**Consecutive user messages and the advisor nudge**

Consecutive user messages are accepted by Claude's Messages API, and the nudge for the beta advisor tool relies on that. The nudge, a reminder that the executor model has not consulted the advisor, goes in its own message after the tool results instead of sharing their message as a sibling block.

```python
messages.append({"role": "user", "content": results})     # tool_result blocks
messages.append({"role": "user", "content": NUDGE_TEXT})  # reminder string
```

Anthropic found the two shapes behaved equivalently on Claude Haiku 4.5 and Sonnet executors. The separate message has the added merit of keeping the reminder clearly distinct from tool output.